**Decision guide: does the Answering Service Care plugin cover your task?**

Someone who uses Answering Service Care and is browsing the Claude plugin marketplace on claude.com will find a plugin under that same name, made by the company Answering Service Care. The questions below match common tasks against what the plugin's marketplace listing claims.

*Do you want to know what you owe, or settle it?* The listing says that the plugin shows your balance. It also provides a secure link for paying, and that link leads to the Client Portal, which is where the listing places the payment step.

*Has the person on call changed?* Updating who is on call is one of the listed functions. The listing pairs it with a second detail that you can update, namely how the on-call person is reached.

*Are you looking for your messages?* According to the listing, the plugin lets you check your Answering Service Care messages.

*Is there something to follow up on?* The listing says that you can set up follow-up items, which it calls To Dos.

A yes to any of these four questions means that the task falls within the plugin's description. In the listing's own words, that description reads: "Check your Answering Service Care messages, set up follow-up To Dos, update who's on call and how they're reached, and see your balance with a secure link to pay in the Client Portal."